The `email` filter on `GET /v1/organizations/users` finds a specific member of a Claude Enterprise organization through the Admin API. Matching ignores letter case, and it tolerates common variants of the same address. For example, `jane+hiring@example.com` matches `jane@example.com`. The Python SDK takes the filter as a keyword argument on the list call:

```python
client = anthropic.Anthropic()

users = client.organization.users.list(email="jane@example.com")

for user in users:
    print(f"{user.id}: {user.email} ({user.role})")
```